**What triggers the "Another organization's External Storage" failure in EFS Test setup? The only other Anthropic org we had was deleted, so I assumed it couldn't matter.**

It can still matter, because this check may count storage destinations that belonged to a deleted organization. In Enterprise Frontier Safeguards (EFS, in beta), an External Storage is Anthropic's record of your bucket, distinct from the bucket itself. When you test an Amazon S3 bucket, the check whose message starts "Another organization's External Storage" fails in two situations. One is that a different Anthropic organization has used some part of this setup. The other is that the bucket name is already in use in an AWS account other than yours.